**What counts as "the same turn" for the web search cap?**

*Experienced with the Claude Messages API. I need the exact rule for when `max_uses` carries over between requests.*

A request continues a turn in two cases: it resumes after `pause_turn`, or its last message contains only `tool_result` blocks. In both, searches from earlier requests in that turn still count toward `max_uses`.

Two exceptions apply:

- Earlier searches that Claude ran from code execution through dynamic filtering (code that filters results, on `web_search_20260209` and later) don't count.
- With Resumable Messages, which are in beta, resuming a turn with a resumption token makes `max_uses` apply to each request rather than the whole turn. The turn's total can then exceed `max_uses`.